"If in doubt, use the weather tool" went into a sailing-club assistant's prompt back when an older model rarely called it. On Claude Opus 4.6, members asking how to tie a bowline now trigger forecast lookups.

Prompts that pushed earlier models toward thoroughness need retuning for Claude Opus 4.6. Tools that once undertriggered (were called too seldom) are likely to trigger appropriately now, so "if in doubt" wording causes overtriggering and should be deleted. Blanket defaults should become targeted guidance:

```text
Before: Default to using the weather tool.
After:  Use the weather tool when it would enhance your understanding of the problem.
```

If Claude Opus 4.6 still reaches for tools too aggressively after those edits, fall back on the `effort` parameter and choose a lower setting.